Long context pricing is one cost that Resumable Messages can bring into play. With this beta Claude API feature, a resuming request continues a paused turn, and the earlier output the model sees is billed as input. The prompt therefore gets larger over the turn. On some models, that added output can trigger long context pricing for the resuming request; the effect does not apply to every model.